Dmitri installed tmux, started `claude` inside it and asked for three parallel workers. All three appeared in a list in his single window, and no new panes opened.

Nothing is broken. In Claude Code agent teams, an experimental feature enabled with `CLAUDE_CODE_EXPERIMENTAL_AGENT_TEAMS=1`, teammates run in-process, meaning inside the main terminal, until the `teammateMode` setting is changed. Installing tmux alone doesn't turn on split panes. Dmitri adds this to `~/.claude/settings.json`:

```json
{
  "teammateMode": "auto"
}
```

With `"auto"`, teammates open in split panes whenever he runs Claude Code inside tmux or iTerm2, and they run in-process in other terminals. That suits someone who moves between terminals during the week. He then runs `claude` inside tmux and asks Claude to spawn teammates.